**Q: We're in a rush and the matter isn't set up in the litigation-legal plugin yet. I assume I can run deposition-prep now and do intake afterward?**

That order isn't allowed. The deposition-prep skill in Anthropic's claude-for-legal litigation-legal plugin has a conflicts gate that it labels "unbypassable." Before building an outline, Claude is instructed to look for the matter slug (the matter's identifier) in this log:

```
~/.claude/plugins/config/claude-for-legal/litigation-legal/matters/_log.yaml
```

If the matter isn't listed, Claude is to refuse and direct you to `/litigation-legal:matter-intake`. Intake has to come first because it runs the conflicts check and writes the `_log.yaml` row that deposition-prep reads from. The scripted refusal ends, "the conflicts check is the gate."